**A setup link that connector partners can't change**

A partner with an MCP server listed in Claude's Connectors Directory may want users to be sent to the partner's own help page while they set the connector up inside Claude. One element of that in-product setup flow is closed to such customization by partners, and it is the help-docs link that Claude displays there.